Managed Agents appears under just two platforms in the availability of classifier refusals, which are the responses returned when a safety classifier declines a request. One is the Claude API and the other is Claude Platform on AWS, and both give the status as Beta. Amazon Bedrock, Amazon Bedrock (bedrock-runtime), Claude Models on Google Cloud and Microsoft Foundry each list classifier refusals for the Messages API only, with no Managed Agents entry.